**Q: New to this. What can I actually change on a federation issuer through the Claude API?**

A federation issuer is an external OIDC identity provider that your organization trusts. The Update Federation Issuer endpoint, `POST /v1/organizations/federation_issuers/{federation_issuer_id}`, takes six body parameters, each optional and nullable:

- `check_jti`: whether JTI single-use (replay protection) is enforced.
- `issuer_url`: the `iss` claim value to match.
- `jwks`: the signing-key configuration, replaced as a whole.
- `jwks_polling_disabled`: accepts only `false`, which re-enables paused polling.
- `max_jwt_lifetime_seconds`: the largest allowed gap between `iat` and `exp`.
- `name`: the slug identifier, unique within the organization.

The `anthropic-version` header is optional as well. You need an OAuth access token with the `org:admin` scope, because Admin API keys are not accepted.